Before picking a model for an agent whose tools take minutes, check that it can keep working on the Claude Messages API while a call is open. Claude Opus 5.6, Opus 5.5, Opus 5 and Opus 4.8 can. So can Claude Sonnet 5.6, Sonnet 5.5, Sonnet 5 and Claude Haiku 5.5, along with Claude Fable 5.2, Fable 5.1, Fable 5, Claude Mythos 5.2, Mythos 5.1 and Mythos 5. The capability is the stable feature async tools, and which of these models have it depends on the platform.